**Always slow, sometimes slow, or up to Claude**

A video transcoder is slow every time, so its calls can always get an immediate "still working" reply. A database query usually returns quickly, so it might get that reply only when a few seconds pass with no outcome. For a third tool, Claude could decide by setting an input that you invented, for example `run_in_background`. In each policy the early reply is a running result (`"status": "running"`), the block that makes a custom tool call async with Claude API async tools on a supporting model.